The agent loop of the computer-use-best-practices quickstart, in Anthropic's claude-quickstarts repository, streams the model's response live to the terminal. Thinking is shown in dim gray, assistant text in normal weight, and every tool call as a cyan line:

```
→ computer({"action": "screenshot"})
```

The loop then executes the requested tool against the real Mac, which can mean taking a screenshot, moving the mouse, typing or launching an app. The outcome is printed as a yellow line beginning with `←`:

```
← computer: [image 105KB]
```